**Vulnerability scanning with Claude Mythos, without Cyber Verification Program access**

An organization can have its code scanned for vulnerabilities by a product that draws on Claude Mythos without holding Cyber Verification Program access. According to Anthropic's announcement of October 21, 2026, the product that allows this is Claude Security, which runs on the company's whole family of models, Claude Mythos included.